An ARN is sitting on the clipboard of a developer at a pet-grooming scheduler. It identifies the key he just made in AWS KMS, and he wants Claude Platform to know about that key.

He registers it as the external key for a customer-managed encryption key (CMEK) setup, using the Admin API. With an `org:admin` access token in `ANTHROPIC_AUTH_TOKEN` and `ANTHROPIC_API_KEY` unset, the Python SDK call is:

```python
import anthropic

client = anthropic.Anthropic()

external_key = client.organization.external_keys.create(
    display_name="grooming-scheduler",
    geo="us",
    provider_config={"type": "aws", "kms_arn": "<key-arn>"},
)
print(external_key.id)
```

The provider `type` is `"aws"`, and `kms_arn` holds the key ARN. The printed ID is needed afterwards to validate the key and attach it to a workspace. This call is for Claude Platform with a key held in AWS KMS. Claude Platform on AWS has its own CMEK steps, as do Claude Enterprise and Claude Models on Google Cloud (Anthropic managed).